A rollout template at a pet-adoption matching service asks two things about every change: how it gets switched on and how it gets rolled back. The change at hand is a record of Anthropic staff views across all of the organization's Claude workspaces.

The feature is Access Transparency, and enabling it for the whole organization takes three steps:

1. Contact the Anthropic account representative to request it.
2. Anthropic confirms that the organization meets the eligibility criteria and enables it at the organization level, which covers all workspaces.
3. Receive `anthropic_access` activities in the Compliance API Activity Feed under the existing Compliance Access Key. If the Compliance API is off, turn it on and create a key.

The rollback field has no self-service answer: Access Transparency cannot be turned off in the Claude Console or through the API.